**Q: Can someone paste a working curl for setting the plugins on a Claude Tag bundle? I keep second-guessing the headers.**

Here is a call to the Claude API's beta Update Bundle Plugins endpoint for Claude Tag:

```bash
curl https://api.anthropic.com/v1/organizations/claude_tag/bundles/$BUNDLE_ID/plugins \
    -H 'Content-Type: application/json' \
    -H 'anthropic-version: 2026-10-21' \
    -H 'anthropic-beta: experimental-claude-tag-2026-10-21' \
    -H "Authorization: Bearer $ANTHROPIC_API_KEY" \
    -d '{
          "plugin_ids": [
            "plugin_01JyHfbRkZvD1gW7oTqXc3Ne"
          ]
        }'
```

Set `$BUNDLE_ID` to the Bundle's identifier, which starts with `capp_`, and `$ANTHROPIC_API_KEY` to your key, which travels as a Bearer token in the `Authorization` header. Swap in your own `plugin_` identifiers. This example leaves the Bundle holding only that one Plugin, because `plugin_ids` replaces the whole list, so include any existing entries you want to keep.